The Claude Code command-line tool changed in Claude for Government release 2026.11.24.1 for organizations whose **Config** page has no **Claude Code** section. The breaking change had three parts. After sign-in, the tool stopped contacting `api.anthropic.com` before fetching a web page. It stopped running helper commands such as `proxyAuthHelper`. It also began ignoring keys such as `permissions.defaultMode`, `modelPicker`, and `policyHelper` in devices' managed settings.